Accurate answers on demand are one benefit that the Mollie plugin listing in the Claude marketplace claims for AI agents. By the listing's account, those answers come from an instant search of Mollie's documentation and support library. The search is attributed to the Mollie MCP server, the same software that turns the Mollie API into a toolkit for agents.